The Compliance API's effective organization settings response reflects an organization's state at read time, and nothing is snapshotted. Use `GET /v1/compliance/organizations/{org_uuid}/settings` when you want the current resolved state. Changes to most of these settings surface as events in the Activity Feed, so turn to the feed to audit who changed what, and when.